To audit a Messages API request builder before pointing it at a new model, ask five questions. Does it send a thinking type other than `"adaptive"`? Does it alter anything ahead of the thinking blocks it returns? Does it pick a tool choice besides `auto` or `none`? Does it include `temperature`, `top_p` or `top_k`? Does `messages` close with an assistant turn the code has prefilled? A yes to any of these means the request can fail with a 400 error on Claude Sonnet 5.6 (`claude-sonnet-5-6`). Leaving `thinking` out entirely is allowed.